Describing the same tool twice in one Go request to Claude is sometimes correct. With the beta streaming tool runner of the Claude API Go SDK, a tool such as a currency converter goes to the runner as an `anthropic.BetaTool`, and a second description carrying its `Name()`, `Description()` and `InputSchema()` goes into `params.Tools` of the `BetaMessageNewParams` request. The second description is a `BetaToolParam`, and its purpose is to set `EagerInputStreaming` on the tool. Input checking then belongs in the handler, because the runner never validates input against the schema.